**`github_access_changes` in Claude Tag Bundle events**

`github_access_changes` is a field of the Activity Feed event `ccr_agent_proxy_profile_updated`, which records changes to a Claude Tag Bundle. It has one item per GitHub organization whose access changed. Item fields include:

* `repos_added`, `repos_removed`: names of repositories that gained or lost write access
* `repo_ids_added`, `repo_ids_removed`: GitHub IDs of those repositories
* `read_only_repo_ids_added`, `read_only_repo_ids_removed`: GitHub IDs of repositories that became or stopped being read-only
* `repos_truncated`: `true` when a long list of write access changes was cut
* `read_only_repo_ids_truncated`: `true` when a long list of read-only changes was cut

The Claude Tag API is in beta, for Claude Enterprise organizations only.